**Checking a machine before running the poller demos**

A teacher preparing a workshop has a fresh laptop and wants to know what to install before running the self-hosted sandbox poller demos from anthropics/claude-quickstarts. He put his API key in `.env` and assumed that was enough.

The host needs four things:

- `docker version` works for his user.
- `ant --version` reports 2.0 or later.
- `jq` is on PATH.
- `ant auth status` shows a login, or `ANTHROPIC_API_KEY` is exported in the shell.

The last item catches him, because the `ant` CLI does not read `.env` on its own. He either logs in or exports the key.

He does not need the Python SDK on the laptop for the Docker demos, since it runs only inside the `docker-memory/` image. The `openshell/` demo has further requirements, including Docker 28 or later.